`supplier-quote-request`, the Claude for Manufacturing skill that asks suppliers to quote a part, gives single-source risk prominent treatment. If only one qualified supplier exists, Claude flags it loudly, because the skill holds that "That is the finding." A worse case arises when the supplier implicated in a quality problem is also the only qualified source. The skill calls this the most serious version of single-source risk and has Claude say so first, before presenting the RFQ package.